Some applications built on Claude Opus 5.5 value quicker output enough to pay extra for it. Claude Platform has an option that makes this trade: Claude Opus 5.5 produces its output faster, and the developer pays premium pricing in place of the model's standard rates. The name of that option is fast mode.